The `access.json` file of the Discord plugin for Claude Code (anthropics/claude-plugins-official) has eight top-level keys: `dmPolicy`, `allowFrom`, `groups`, `mentionPatterns`, `ackReaction`, `replyToMode`, `textChunkLimit` and `chunkMode`. It is stored at `~/.claude/channels/discord/access.json`. A complete example looks like this:

```jsonc
{
  "dmPolicy": "pairing",
  "allowFrom": ["184695080709324800"],
  "groups": {
    "846209781206941736": {
      "requireMention": true,
      "allowFrom": []
    }
  },
  "mentionPatterns": ["^hey claude\\b"],
  "ackReaction": "👀",
  "replyToMode": "first",
  "textChunkLimit": 2000,
  "chunkMode": "newline"
}
```